**Reaching the API from behind an office gateway**

All outbound traffic at Ingrid's engineering firm passes through an intermediary server, and her Ruby script has to send its Claude API calls the same way.

Version 1.71.0 (2026-09-15) of the Anthropic Ruby SDK added a `proxy` client option, so Ingrid upgrades and sets `proxy` when creating the client. The SDK's cloud clients began accepting `proxy` later, in version 2.23.0 (2026-12-18).

The 1.71.0 release carried other additions. The web fetch tool gained `url_sources`, and the user profiles methods gained a `workspace_id` parameter. Two items shipped in beta: the compaction parameter with signed compaction blocks, and `thinking_mismatch_allowed` entries in `input_transformations`. The `proxy` option was not labeled beta, so Ingrid's fix is a client setting on 1.71.0 or later.